Deleting a widget that Claude made for the iPhone or iPad Home Screen doesn't erase what the widget sent to Claude beforehand. Earlier requests remain, and so do the safety checks of the widget's actions. For this beta feature of the Pro, Max, and Ultra plans, those already-sent requests are kept in line with Anthropic's data retention practices.